**Where the elapsed-time line lands in a Messages API history**

On a first turn, the model receives its prompt and the clock line as separate text blocks:

```python
[{'role': 'user',
  'content': [{'type': 'text',
    'text': 'Find the best settings for our process.'},
   {'type': 'text', 'text': '[elapsed 192s]'}]}]
```

When the newest message ends in a `tool_result` block, two newlines and the line are added to that block's content; in remaining cases one more text block is attached. Old stamps are never removed, which lets an agent work out the duration of its own steps. The Python function responsible is `stamp_elapsed(messages, clock)` in the Claude Cookbook recipe "Multi-agent teams under latency pressure and budgets".